**Running memory operations in chat or generating Python for them**

Someone who wants to store a document or run a semantic search right away can ask in plain language, and Claude calls the MCP tools that do it; creating embedders and managing memory spaces work the same way. Someone who is instead building a complete retrieval-augmented generation (RAG) pipeline or a retrieval application can have Claude write Python scripts against the SDK. These are the two usage modes of GoodMem, a memory plugin for AI agents in the Claude plugin marketplace.